The Plugins API has two setup requirements that come before any request. First, the organization must be on a Claude Enterprise plan. Second, the organization's primary owner creates an Enterprise Admin API key in claude.ai, on the page found at **Organization settings** > **API** (https://claude.ai/admin-settings/api-access). That key is given the `read:plugins` scope, the `write:plugins` scope, or both, where a scope is a permission attached to the key. Two other scopes also allow reads.